**What on earth is a "dream" in our activity feed?**

*I was scrolling through Compliance API results and found `platform_dream_created`. Is that a joke event?*

It's a real one. A Dream is an asynchronous memory-consolidation job, and `platform_dream_created` says that such a job was created. The activity feed at `GET /v1/compliance/activities` has two more types for Dreams. `platform_dream_cancelled` means the job was cancelled before it completed, and `platform_dream_archived` means it was archived.

Note the double "l" in `cancelled` when you filter. This request returns all three types:

```
GET /v1/compliance/activities?activity_types[]=platform_dream_created&activity_types[]=platform_dream_cancelled&activity_types[]=platform_dream_archived
```